To let Claude work with Affinity by Canva, a user starts in the Affinity app: open it, then go to Settings. That is where the configuration options labelled MCP Server are located. According to the Claude marketplace listing, these two steps are how a user enables the Affinity MCP server, the locally running component that links Claude with the desktop app.